A solutions engineer at a translation services company receives an AWS KMS key ARN from a new client. He wants to register it with his Anthropic organization from the terminal, tied to that client.

The Claude API's beta Create External Key endpoint handles both in one request. The `provider_config` carries `type: "aws"` and the `kms_arn`, while `user_profile_id` binds the key to the user profile that represents the customer:

```bash
curl https://api.anthropic.com/v1/organizations/external_keys \
    -H 'Content-Type: application/json' \
    -H 'anthropic-version: 2026-10-21' \
    -H "Authorization: Bearer $ANTHROPIC_API_KEY" \
    -d '{
          "provider_config": {
            "kms_arn": "arn:aws:kms:us-east-1:111122223333:key/abcd1234-5678-90ab-cdef-000011112222",
            "type": "aws"
          },
          "user_profile_id": "uprof_01SDCCSbTxrXDpWc1phhtcfK"
        }'
```

He substitutes the client's ARN and profile ID, checking the latter because the binding cannot be changed later. In the example 200 response to this request, the AWS `provider_config` also contains `region` (`us-east-1`) and `role_arn` (`arn:aws:iam::111122223333:role/anthropic-cmek`). The bound key can only be attached to a Workspace with the same user profile.